# Design note: collection calls for an organization inventory tool (Anthropic TypeScript SDK)

This tool lists and creates organization resources through `client.organization` in the Anthropic TypeScript SDK. For each resource below, one collection path serves two methods: `list` sends a GET, and the creating method sends a POST.

| Resource | Collection path | POST method and result | `list` result |
|---|---|---|---|
| `client.organization.federation.rules` | /v1/organizations/federation_rules | `create`, `FederationRule` | `FederationRulesPageCursor` |
| `client.organization.serviceAccounts` | /v1/organizations/service_accounts | `create`, `ServiceAccount` | `ServiceAccountsPageCursor` |
| `client.organization.invites` | /v1/organizations/invites | `create`, `OrganizationInvite` | `OrganizationInvitesPage` |
| `client.organization.workspaces` | /v1/organizations/workspaces | `create`, `Workspace` | `WorkspacesPage` |
| `client.organization.workspaces.members` | /v1/organizations/workspaces/{workspace_id}/members | `add`, `WorkspaceMember` | `WorkspaceMembersPage` |

Three differences shape the design.

The list result types follow two naming patterns. Federation rules and service accounts return types ending in `PageCursor`, while invites, workspaces and workspace members return types ending in `Page`. The tool therefore records the exact type for each resource and does not derive it from the resource name. The invite types also carry an `Organization` prefix that the property name `invites` lacks.

Arguments differ as well. The first four resources sit directly under the organization, so `create({ ...params })` and `list({ ...params })` take only a params object. Members belong to one workspace, so their calls are `list(workspaceID, { ...params })` and `add(workspaceID, { ...params })`, and the tool gathers workspaces before members.

Finally, the SDK's property names are camelCase where the paths use underscores: `serviceAccounts` maps to `service_accounts`, and the nested `federation.rules` maps to the single segment `federation_rules`.